A customer-managed encryption key (CMEK) might not take effect at the moment an organization sets it up. The delay matters for Security posture attestations in claude.ai, because CMEK encrypts an attestation's comment, the written answer saved when someone attests to a security control. Any comment saved before the organization's key takes effect stays under Anthropic's key.